"Change or stop using your bucket" describes what an Enterprise Frontier Safeguards (EFS) customer keeps when a platform on Claude Platform deletes their user profile: the bucket, any key, and Anthropic's access to both. The platform has the customer leave all of these in place even though archiving the linked workspace has detached the bucket. If the customer wants to remove Anthropic's access, the platform talks to its Anthropic account team before that happens.